**How can I get Claude Code to do a thorough review of a GitHub pull request?**

Use `/ultrareview`, a command added in Claude Code 2.1.111. It runs a comprehensive code review in the cloud, using parallel multi-agent analysis and critique. There are two ways to invoke it:

```
/ultrareview
/ultrareview <PR#>
```

The first form, with no arguments, reviews your current branch. The second takes a pull request number, then fetches and reviews that specific GitHub PR. A later release, 2.1.113, gave the command a faster launch with parallelized checks and a diffstat in the launch dialog.